**Spreading `process.env` into `env` (TypeScript Agent SDK)**

`...process.env` belongs inside the `env` option whenever a TypeScript Claude Agent SDK session sets its own environment variables and still needs the inherited ones. In TypeScript, `env` replaces the environment of the Claude Code subprocess that runs the session, so any variable missing from the object is absent from that process. Spreading `process.env` first carries over inherited variables such as `PATH`, `HOME`, and `ANTHROPIC_API_KEY`, and your additions follow it.

```typescript
const options = {
  env: { ...process.env, ANTHROPIC_BASE_URL: "https://gateway.example.com" },
};
```